A video-captioning service moves its agent to a self-hosted Claude Managed Agents server. Reviewing sessions, the developer expected the agent to write a script that drives its tools, but it makes the calls itself.

This is the expected behavior for async tools on a self-hosted server. An agent with async tools makes each call directly instead of writing a script, so monitoring code should not look for a script.

The inference setup also matters. If the server sends model calls through a model gateway, or uses Amazon Bedrock in AWS GovCloud, sessions should be created without async tools. The captioning team should check its provider first, and if it later places a model gateway in front of the model, it must leave async tools out of new sessions.